Setup for signing in with Claude (beta) involves an organization and an app registration. The developer needs a Claude Console organization on the first-party Claude API, which is `api.anthropic.com`. The developer then registers the product as an OAuth app, and the registration supplies the client ID. A single OAuth app serves both entry points: the developer's connector in Claude uses it, and the product, meaning the app or website, uses the same one.